Getting rid of a Claude-made iOS widget can take more than the widget with it, so read the alert. When it names a scheduled task, the task goes, its past runs go, and chats from those runs may go as well. For these widgets, a beta on Pro, Max, and Ultra, the deletion is done in Artifacts: open the widget there, tap the "···" menu, and choose "Delete."